A patent practitioner who is not an attorney produces two documents in one week, one for a pending patent filing and one on an open source licence question, and wonders whether they will be labelled alike. Having chosen "registered patent agent" in the cold-start interview of the ip-legal plugin (Anthropic's claude-for-legal repository), she is told how privilege will be handled. Outputs on matters "reasonably necessary and incident" to patent prosecution before the USPTO are marked as privileged, based on the patent agent-client privilege recognized in *In re Queen's University at Kingston*. Outputs outside USPTO practice, such as trademark, copyright, OSS, trade secret, contracts or general advice, are marked `CONFIDENTIAL — NOT PRIVILEGED`, because the skill says the privilege does not reach them. Those outputs are also flagged to bring to a supervising attorney before she relies on them.